Each `agent.custom_tool_use` event on a Claude Managed Agents stream tells the client that the agent invoked a custom tool. `event.name` identifies the tool and `event.input` holds its input. Receiving the event is not permission to act: the `evaluated_permission` field decides whether the client runs the tool. In the TypeScript SDK, these events come from `client.beta.sessions.events.stream(session.id)`.

```typescript
case "agent.custom_tool_use":
  console.log(`\nCustom tool call: ${event.name}`);
  console.log(`Input: ${JSON.stringify(event.input)}`);
  // evaluated_permission decides whether you run it
  break;
```